Code that turns thinking off explicitly works on Opus 4.7 and Opus 4.8, yet the same Claude API request gets a 400 once it is pointed at Fable 5, 5.1 or 5.2, or at Mythos 5, 5.1 or 5.2. No effort level avoids the error. The field responsible is the disabled thinking type:

```json
{"thinking": {"type": "disabled"}}
```

For those six Fable and Mythos models, the remedy is to send no `thinking` parameter at all.